**I'm new to connectors. If we hook Claude up to Microsoft 365, can an employee use it to pull up files they were never given access to? And is it reading our data in the background?**

Employees gain no extra access. Through the Microsoft 365 connector, Claude mirrors each user's existing Microsoft 365 permissions, so a member can't reach anything through Claude that they couldn't already see directly in Microsoft 365. The connector uses delegated permissions, meaning Claude acts on behalf of the individual user.

As for timing, Claude accesses Microsoft 365 on request: when the user asks, or when a scheduled task that the user set up needs it.